**Q: New admin here. How can I tell by API whether our members are allowed to make their own skills, and whether they can use the ones that come from connectors?**

Request `GET /v1/compliance/organizations/{organization_id}/settings` from the Claude Compliance API and find two boolean entries in `settings`. The first, `user_skill_creation_enabled`, corresponds to the admin setting "User-created skills" and reports whether members can upload or create their own skills and plugins in Claude. Claude Code skills and plugins stored on a member's computer are outside what it governs. The second, `skills_over_mcp_enabled`, reports whether members can use the skills that connectors serve. Both values are organization-level: limits that come from a particular member's role are not reflected in this response.